A hand-written loop over Claude message threads (beta server-side conversations, header `message-threads-2026-08-12`) needs one more check once it adds a schema or strict tools. Output can fail to ever match the schema. The Messages API might not store that response, and the SDK's thread helper can still hold on to it. Rather than continuing until a 404 comes back, the loop should omit the response from its copy of the history and create a new thread right away. The signals to watch for are an `error` event on a stream and `stop_reason: "schema_enforcement_failed"`.